**Paying for data that is read once**

Fetching a list of accounts, then the invoices for each, then the status of each invoice produces a long chain of calls. Under standard tool use in the Claude API, every response lands in Claude's context and Claude reasons over it before issuing the next call, so time and tokens go to records that mostly never matter again. The alternative is for Claude to write the whole sequence as one script, a server-side feature named programmatic tool calling.